Before Saturday's session, a math circle volunteer wants a short list of things students can try when they are stuck on any kind of problem. The solver heuristics file of Anthropic's math-olympiad plugin, solver_heuristics.md, offers one, written for the plugin's solver subagents. It lists six core moves from Pólya's "How to Solve It".

The first is to recall a related problem, meaning one with the same unknown or the same structure rather than the same problem. The file's example is that covering points with lines has the same shape as covering lattice points with arithmetic progressions. The next four are to specialize, generalize, drop a condition and work backwards. The sixth is to introduce an auxiliary element, something absent from the problem statement, such as a new variable, a reflection or a well-chosen function.